Two days after launch, a pharmacy chain's store-locator chatbot fails for one shopper, and the engineer on call wants Anthropic's help with that one call. All she has is a rough timestamp and a screenshot, which don't pin down a single request among thousands.

The Claude API already labels each call. Every response carries a `request-id` header whose value is unique to that request and looks like `req_018EeWyXxfu5pfWkrYcMdjWG`. When the call fails, the JSON error body repeats the same identifier in its `request_id` field, so either place gives the same value.

She changes the chatbot's logging to store the `request-id` header next to each conversation turn. When she contacts support about a specific request, she pastes that ID into the message, which helps get the issue resolved quickly.